Priyanka builds an internal dashboard and wants a history of who flipped which organization-wide switch in Claude, instead of asking admins to log changes in a spreadsheet by hand. The Compliance API covers this through `GET /v1/compliance/activities`, which lists activities for her tenant page by page.

Settings changes arrive as a `ClaudeOrganizationSettingsUpdated` activity, and its `updates` array holds an entry for each setting that changed. For on/off settings like `artifact_connectors_enabled` or `claude_meetings_enabled`, the entry names the setting in `type` and may include `previous_value` (before the change) and `current_value` (after it). Both are optional, and either can be `true`, `false` or null:

```json
{
  "type": "claude_meetings_enabled",
  "previous_value": false,
  "current_value": true
}
```

Her parser therefore has to tolerate missing and null values. It should also keep paging until `has_more` is `false`, since a short page does not signal the end.